**`client.organization.plugins.versions.download` (Anthropic Python SDK)**

`client.organization.plugins.versions.download(version, *, plugin_id, **params)` downloads the content of one version of an organization plugin. The Anthropic Python SDK sends GET /v1/organizations/plugins/{plugin_id}/versions/{version}/content and returns a `BinaryAPIResponse`. Pass `version` positionally and `plugin_id` by keyword, since everything after the `*` in the signature is keyword-only.

```python
content = client.organization.plugins.versions.download(
    version, plugin_id=plugin_id
)
# BinaryAPIResponse
```